**ingest vs. read role in an EFS S3 bucket: who can do what?**

These two IAM roles in Claude Platform's Enterprise Frontier Safeguards (EFS) S3 setup split writing from reading.

The `ingest` role holds `s3:PutObject`, `s3:AbortMultipartUpload` and `s3:ListMultipartUploadParts` under `slab/`, `media/`, `safeguards-data/slab/` and `safeguards-data/media/`. It has no S3 grant to get or delete an object, and nothing under `slab-manifest/` is open to it.

The `read` role reaches two more prefixes, `slab-manifest/` and `safeguards-data/slab-manifest/`, but its S3 grants stop at fetching and listing. It gets objects and versions (`s3:GetObject`, `s3:GetObjectVersion`) and lists (`s3:ListBucket`, `s3:ListBucketVersions`) with an `s3:prefix` condition restricting it to those six prefixes.